**Questions and Answers: The Check Server for Claude**

*What does the Check server connect Claude to?*
It links Claude to the Check Payroll API. The server is listed in the Claude marketplace on claude.com.

*What can be managed through it?*
The listing names companies, employees, contractors, payrolls, tax parameters, filings, payments and embedded UI components.

*Which jobs is it meant for?*
Five uses are given. The server is used to onboard businesses and workers, to run and approve payrolls, to generate audit and census reports, to configure benefits and deductions, and to create embeddable component links.

*Which of the listed tools deal with tax?*
Four have tax in their names. Two form a pair for employee tax parameter settings: `bulk_get_employee_tax_param_settings` and `bulk_update_employee_tax_param_settings`. The third, `bulk_update_exemptible_taxes`, is also a bulk tool. The fourth, `create_company_tax_elections`, is named for tax elections at the company level.

*Are there tools that involve partners?*
Yes. The Check listing shows two authorization tools, `authorize_employee_partner` and `authorize_integration_partner`, which differ in the kind of partner that they name.

*Is there a tool for cancelling an implementation?*
The listing includes one called `cancel_implementation`.

*Does the server cover contractors as well as employees?*
Both are among the things that Claude can manage through the Check Payroll API, and the onboarding use applies to workers along with businesses.